**Finding MCP example servers that are no longer maintained**

Some Model Context Protocol (MCP) example servers have stopped being actively maintained and have been archived. They remain accessible, but only as a historical reference. A person who wants to look at one of these older examples will find it on GitHub in the repository named `modelcontextprotocol/servers-archived`, at https://github.com/modelcontextprotocol/servers-archived.